The time chart's verdict in the claude-tag-oncall charts reference starts from the null hypothesis: before any chart, Claude says whether anything is actually stuck, and as of when. Each interval of the window then goes into exactly one bucket: working; waiting on its own child tasks; start-up (submission until the first visible work, a number always stated); deliberate waits (sleeps, backoff); waiting on infra; blocked on a person (an approval gate or requested input, stated even at zero); stuck or retrying without progress; or unaccounted.